**Decision guide: what to settle with other teams before an agent's first eval**

Several decisions in Anthropic's article "Don't let infrastructure slow down your agent build" (Alexander Bricken, December 14, 2026) need agreement from people outside the team building the agent.

**How much data should be copied?** Copying real records for evals gets hard with large volumes and personally identifiable information (PII). Anthropic recommends taking only the tables the process reads and writes at first. Data owners should agree on the copying frequency and on who may view the tables.

**How are the copies produced, and where are they used?** Engineering teams are often needed to set up staging or UAT (user acceptance testing) environments that create time-stamped replicas of backend data automatically. Location can matter as well. When eval data on one forward deployed engineer engagement held customer PII, Anthropic agreed to handle it only within that customer's network.

**Should the runtime be built or adopted?** A runtime is where both the evaluation agent and the production agent should run. It lets a team pin the harness, containerize it and apply a network policy with resource limits. A team that doesn't want to build one can consider Claude Managed Agents as one option.

**Which hosts may the agent call?** In most enterprises, the runtime's network policy sends outbound traffic through the company's egress proxy, and that proxy has to allow every host the agent calls.

**Where do transcripts live?** A transcript records the agent's tool calls and results, so it contains whatever the agent read. Compliance will want to determine the storage location, who has access and the retention period. The review page of the observability platform shows those same records, which means hosting it inside the network with single sign-on and a deployment approval.